**Which systems does the Claude Code npm package cover?**

*We build images for several architectures, including musl-based Linux. Also, our setup skips optional dependencies. Problem?*

The `@anthropic-ai/claude-code` npm package supports eight platforms:

- `darwin-arm64`
- `darwin-x64`
- `linux-x64`
- `linux-arm64`
- `linux-x64-musl`
- `linux-arm64-musl`
- `win32-x64`
- `win32-arm64`

Both musl variants are on that list. Skipping optional dependencies is a problem, though. The native Claude Code binary is itself delivered as a per-platform optional dependency, such as `@anthropic-ai/claude-code-darwin-arm64`, so your package manager must allow them. If the binary is missing once the install finishes, the Claude Code troubleshooting docs cover that case.